`authorization_check_unavailable` is an error code that the Claude API's beta List Eligibility Lists endpoint, `GET /v1/user_profiles/eligibility_lists`, can return. It comes with HTTP status 503 and appears as the value of `error.details.error_code` in the response body. The endpoint, which only Anthropic-approved platforms can call, may also return the general HTTP errors that apply to any method.